The secure sign-in form, where Claude asks users for sign-in details while browsing, has no toggle of its own in a Team or Enterprise organization's admin settings. It follows the browser settings: once an admin turns off the built-in browser or Claude in Chrome, Claude can no longer request the form for that browser. There is also a platform condition. Tasks started on claude.ai or in the Claude app need Claude Desktop on macOS or Windows for the form to work.